**Q: A colleague says a stronger Claude model at low effort always ends up cheaper. Can I adopt that as our default without testing?**

Test it first. The "stronger model at lower effort" pattern is frequent, but it has a defined scope: it was measured at list prices, on ordinary-sized tasks, and it depends on the benchmark. Your workload may behave differently. Input-heavy, single-shot tasks that are insensitive to effort form an exception class where per-token price dominates. Verify the pattern on your application's own eval by walking through combinations of Claude model tier and effort level, measuring cost and quality in each, and let those results choose the default.